**Does anything in the litigation-legal plugin keep an eye on court filings when I'm not actively working a case?**

That is the role of the **docket-watcher** agent. Anthropic's Litigation Counsel Plugin separates interactive commands, which run when you invoke them while working a matter, from scheduled agents, meant for what moves while you aren't looking. docket-watcher, with a default cadence of weekly, watches court dockets for matters in the active portfolio. It pulls new filings, computes candidate deadlines and cross-references each matter's history and deliverables. One condition applies: the plugin's README says no automatic scheduling is shipped. Scheduled-tasks integration needs an MCP server configured in your environment, and the README suggests a recurring calendar reminder for invoking weekly commands.